Under the data retention exemption, Covered Models (the models that require data retention) run with a vendor's Legacy zero data retention, or Legacy ZDR. It takes effect when the vendor moves the company's Claude requests, not when Anthropic grants approval. The company should report its approval to the vendor and ask when the move is complete. The exemption holds only if the vendor has Legacy ZDR and has finished its own steps with Anthropic, and it excludes Cyber Verification Program requests.